**Specification: a console progress view for Claude Managed Agents sessions (Java)**

*Purpose.* Show a user what a Managed Agents session is doing while a turn runs, using the event stream that `client.beta().sessions().events().streamStreaming(session.id())` returns.

*Dependency.* The view iterates that stream with `for (var event : stream)`, which requires version 3.3.0 or newer of the Anthropic Java SDK.

*R1, agent text.* On `isAgentMessage()`, walk the content blocks and print those that contain text.

*R2, tool activity.* On `isAgentToolUse()`, print the tool's `name()`.

*R3, MCP calls.* A call to an MCP tool does not arrive as an agent tool-use event. It has its own variant, `isAgentMcpToolUse()` / `asAgentMcpToolUse()`. Both variants expose `id()` and `evaluatedPermission()`, and a paused call of either kind is answered with `BetaManagedAgentsUserToolConfirmationEventParams`, so approval handling must cover both branches.

*R4, errors.* On `isSessionError()`, print a notice and remain in the loop, since work can stay open after an error.

*R5, termination.* On `isSessionStatusTerminated()`, stop reading.

```java
for (var event : stream) {
    if (event.isAgentMessage()) {
        event.asAgentMessage().content().forEach(block -> block.text().ifPresent(textBlock -> System.out.print(textBlock.text())));
    } else if (event.isAgentToolUse()) {
        System.out.println("\n[Using tool: " + event.asAgentToolUse().name() + "]");
        // answer the call here if it paused
    } else if (event.isAgentMcpToolUse()) {
        // answer the call here if it paused
    } else if (event.isSessionStatusIdle()) {
        if (!event.asSessionStatusIdle().stopReason().isRequiresAction()) break;
    } else if (event.isSessionError()) {
        System.out.println("\n[Error]");
    } else if (event.isSessionStatusTerminated()) {
        break;
    }
}
```

*Acceptance.* After an `[Error]` line, any later agent text still reaches the console.